Messages from the last working day are the raw material for a standup update in the partner-built Slack plugin of anthropics/knowledge-work-plugins. To collect them, step 2 of the plugin's `standup` command has Claude restrict a search by author, with the filter `from:<@USER_ID>` for the current user, and by time, with `after:` set to yesterday's date. The tool named for this search is `slack_search_public`.